`AskUserQuestion`, the tool through which Claude puts a question to the user, affects tool calls written after it in the same reply. Version 0.3.345 of the Claude Agent SDK for TypeScript changed the rule. Before the question is answered, only read-only tools start. Once the answer arrives, every later call that has not started receives a skipped result.